**Q: We get Claude through Amazon Bedrock, but the Claude Code extension in VS Code greets me with an Anthropic sign-in screen. How do I point it at Bedrock?**

Claude Code connects directly to Anthropic's API by default, so a provider needs three setup steps. They're the same for Amazon Bedrock, Google Cloud's Agent Platform, and Microsoft Foundry:

1. Turn off the sign-in screen. Search VS Code's settings for `claudeCode.disableLoginPrompt`, the **Disable Login Prompt** setting, and check the box.
2. Set up your provider by following the Claude Code guide for it.
3. Save the environment variables from that guide in the `env` block of `~/.claude/settings.json`.

On a third-party provider, features needing a claude.ai account, such as voice dictation, aren't available.